A Bundle target, in the beta Claude Tag API for Claude Enterprise organizations, records a single attachment: one Bundle on one Slack channel or one Slack workspace. Its object type is `beta_claude_tag_bundle_target`, on the resource `beta/organization/claude_tag/bundles/targets`. The target doesn't contain the ID of its own Bundle. Requests for a target need two values, the target ID and the Bundle ID.